**Q: We retired a coding convention and I want its memory gone from the store. Python call? And is that a total wipe?**

Use `delete`, passing the memory's ID and the ID of the memory store that holds it:

```python
client.beta.memory_stores.memories.delete(
    mem.id,
    memory_store_id=store.id,
)
```

It isn't a total wipe. In Claude Managed Agents memory stores (beta), every change to a memory is recorded as a memory version, an immutable snapshot, and deleting the memory doesn't delete those versions. The entry leaves the store, but its earlier snapshots stay reachable through the memory version endpoints while they're retained. Each version is kept for 30 days after it's written and might be deleted after that.